**Off-limits and budget checks in end-state grading**

Off-limits checks and budget checks are the restraint half of an end-state eval, which scores a Claude agent by the state it leaves in a disposable workspace. The first confirms that the agent touched nothing it was supposed to leave alone. The second confirms that its step count and tool-call count stayed within budget. Both run programmatically next to the success checks: tests pass, the diff applies cleanly, and the expected files, rows or values are present.